**Q: Import paths for a browser toolset driver in TypeScript? I can't find the base class and the input types in one place.**

They live in two modules of the Anthropic TypeScript SDK. For the beta browser toolset (`browser_toolset_20260801`), the helper names come from `@anthropic-ai/sdk/helpers/beta/toolsets`: the abstract class `BetaAbstractBrowserToolset20260801`, the options type `BetaBrowserToolsetOptions` and the call context type `BetaToolsetCallContext`. The generated types, such as `BetaBrowserNavigateInput`, come from `@anthropic-ai/sdk/resources/beta`.

```ts
import {
  BetaAbstractBrowserToolset20260801,
  type BetaBrowserToolsetOptions,
  type BetaToolsetCallContext,
} from '@anthropic-ai/sdk/helpers/beta/toolsets';
import type * as Beta from '@anthropic-ai/sdk/resources/beta';
```

With the namespace import on the last line, you write the input type of the `navigate` member as `Beta.BetaBrowserNavigateInput`, and the one for `screenshot` as `Beta.BetaBrowserScreenshotInput`.